**I've run maintenance for a long time, and a bare list of guesses is useless to me. Am I right that breakdown-diagnosis in Claude for Manufacturing backs up each cause it ranks?**

Yes. In Anthropic's Claude for Manufacturing plugin, the breakdown-diagnosis skill attaches four things to each candidate cause in its ranking. The first is the evidence that supports the candidate. The second is a citation of the specific prior work orders behind it. The third is the expected fix, and the fourth is the cheapest test that would tell the candidates apart, which the skill's quick start calls the "cheapest discriminating test." The ranked list is a draft that the technician applies.